When a hook meant for both `Edit` and `Write` stays silent on a Claude Code version older than v2.1.191, look at how the tool names are separated. Those releases read a comma literally, so a value such as `"Edit,Write"` matches no tool at all. There are two fixes: upgrade to v2.1.191 or later, where the comma works as a list separator, or rewrite the hook's `matcher` string with the pipe separator, as `"Edit|Write"`.